**Q: Claude Opus 5.6 acted as if it never saw a reviewer's decision that I passed along after some tool results. Is there a fix?**

Give the note an opening line that introduces it. When a decision or handoff note arrives after tool results, Claude Opus 5.6 might ignore it unless the first line says what the text is. Instead of sending the bare decision, write something like:

```text
The reviewer has made a decision about the migration, given below.
Keep the old column for now.
```

Add the note as new content at the end of the conversation. Claude Opus 5.6 has preserved thinking, so editing an earlier message to insert the decision can invalidate the thinking after it and cause a 400 error from the Claude API.